# What a plugin release pipeline has to remember between requests

A pipeline built on the Plugins API uploads each tagged build from CI and controls when that build is served to members of a Claude Enterprise organization. It works for an organization-owned plugin in a `manual` marketplace, because marketplaces synchronized from Git refuse uploads. Beyond that precondition, the job depends on a few stored values.

**The credential.** Keep one Enterprise Admin API key that has both `read:plugins` and `write:plugins`.

**The marketplace ID, if any.** It comes from this lookup:

```
GET /v1/organizations/plugin_marketplaces?owner_type=organization&source=manual
```

The ID is passed as `marketplace_id` when `POST /v1/organizations/plugins` creates the plugin. A pipeline that targets the library marketplace stores nothing here, since omitting `marketplace_id` selects it.

**The ID of the version you want served.** At creation time this is the first build, which automatically becomes the served version. The create response returns its ID as `latest_version_id`. Save it at once, and afterward keep the ID of each version that the pipeline sets as served.

**The plugin's `latest_version_id` before each upload.** Record it first, and only then send the new build:

```
POST /v1/organizations/plugins/{plugin_id}/versions
```

The third and fourth values start out equal but mean different things. One names the version you intend members to have. The other is a snapshot of the newest stored version just ahead of an upload.

One rule covers both upload requests, the initial create call and each later version upload. When either returns a `5xx`, or its response never arrives, do not resend it immediately. Work through the failed-upload procedure first, and send the request again only after that.